**Running a callback at set points in an agent's lifecycle**

When Python code needs to run at a predetermined point in an agent's lifecycle, and not at a moment the model picks, the Claude Agent SDK provides a set of named events to attach it to. Four of those event names are `Stop`, `PostToolUse`, `PreToolUse` and `UserPromptSubmit`, and the SDK has others as well. The SDK fires the attached callback automatically when the event occurs. A callback attached to a lifecycle event in this way is a hook, configured through the `hooks` option of `ClaudeAgentOptions`.